Only two models can change effort mid-conversation on both Bedrock offerings, and they are Claude Opus 5.5 and Claude Fable 5.1. The other Bedrock-supported models each sit on one side. Claude Mythos 5.1 is on the three-model Amazon Bedrock list alone, while Claude Sonnet 5.6, Claude Opus 5.6, Claude Mythos 5.2 and Claude Fable 5.2 appear solely on the six-model Amazon Bedrock (`bedrock-runtime`) list. The feature in both cases is per-message effort, in beta for the Messages API.